**Q: Can I override the existing-arrangement stop in worker-classification?**

Yes, with a clear instruction. The worker-classification skill in the employment-legal plugin of Anthropic's claude-for-legal repository has a prospective-only gate that halts analysis when the worker has already started. A user passes it only by saying "proceed anyway" or giving an equivalent explicit instruction. A hesitant "I guess" does not count, and the skill tells Claude to re-prompt in that case. The override has a narrow purpose. It is meant only for forward-looking planning, such as asking "if we were structuring this fresh today, how should we think about it?", and only when the user has a separate plan for the remediation question.